Three workers in a restaurant-ordering assistant wake up together and each sends the same café's renewal credential within a few seconds. The third gets `invalid_grant`, and the on-call engineer fears that the café has been disconnected.

With Linked billing on Claude Platform OAuth, a Beta Service, every refresh replaces the refresh token that was sent. Inside the 30 seconds after that replacement, two kinds of resend get `invalid_grant` while the connection, the record tying the customer's Claude organization to one of the app's user profiles, stays in place:

* any resend after the first one
* a first resend, when the token was under 30 seconds old at the moment it was replaced

The third worker hit the first case, so the café is still linked. The workers should stop sending that token. A lock per customer, shared by all replicas, keeps them from racing again.